Months ago, an engineer at an online tutoring company connected three deploy pipelines to Claude by hand, using the Claude Console's **Connect workload** wizard. The team now keeps its configuration in version-controlled infrastructure files, and his first plan is to build all of that setup again from code.

The wizard produced Workload Identity Federation (WIF) resources: issuers (registered identity providers), service accounts (non-human identities) and rules (bindings between the two). He should list these through the Admin API and import them into the infrastructure-as-code state, not recreate them. With an `org:admin` token, the Python SDK shows what exists:

```python
client = anthropic.Anthropic()

for issuer in client.organization.federation.issuers.list(limit=20):
    print(f"{issuer.id}: {issuer.name}")
```

`client.organization.service_accounts.list()` and `client.organization.federation.rules.list()` do the same for service accounts and rules.